T-MSIS TAF is Medicaid claims benchmark data, and it is not public. According to REFERENCE-DATA.md in the fraud-detection skill of Anthropic's healthcare repository (anthropics/healthcare), access is gated by a DUA through ResDAC. The file lists T-MSIS TAF among the Medicaid pharmacy and utilization datasets without assigning a detector to it, and it notes that DQ Atlas, which carries quality metrics, is public.